A core facility manager keeps hearing a student complain that the available instrument isn't the one he would have chosen, and she wants a historical case to show him. Phase 4 of the Parameter Fixation Strategy, in the scientific-problem-selection skill of Anthropic's Bio-Research plugin, uses Illumina's next-generation sequencing as an example of constraints driving innovation. As the skill tells it, the field got Illumina's approach of many short reads, which initially looked like a limitation and seemed inferior to long reads. Working within it produced computational methods such as assembly algorithms, novel applications including RNA-seq, ChIP-seq and ATAC-seq, and unexpected uses such as protein folding via sequencing. The skill also credits it with biochemical creativity to work within the constraints.